**`managedMcpServers` and OAuth connectors in Claude Desktop v2.37337.1 (3P)**

`managedMcpServers` handling changed for third-party (3P) deployments in Claude Desktop v2.37337.1 (2026-10-13). An entry with a malformed `toolPolicy` was no longer dropped; it was kept with the affected tool, or every tool, blocked, and a configuration error was reported. In the same release, OAuth-protected MCP connectors asked users to sign in again once after the update, and again whenever a connector's URL changes.